`system_:` is the keyword that carries the system prompt in `client.messages.create` in the Anthropic Ruby SDK. Its name ends in an underscore so that it does not shadow Ruby's built-in `Kernel#system` method. The value is an array of text blocks. Those blocks can be written as plain Ruby hashes, which the SDK accepts through its `OrHash` type alias.

```ruby
message = client.messages.create(
  model: :"claude-opus-5-6",
  max_tokens: 16000,
  system_: [{ type: "text", text: long_system_prompt }],
  messages: [{ role: "user", content: "Summarize the key points" }]
)
```